Four kinds of live transcription events have to reach `TranscriptionManager`, the handler class in the Zoom plugin's C++ example for the Zoom Video SDK on Windows. `OnError` receives the `spoken` and `transcript` languages from `onLiveTranscriptionMsgError`. `OnOriginalLanguageReceived` is fed by `onOriginalLanguageMsgReceived`, and `OnMessageReceived` by `onLiveTranscriptionMsgInfoReceived`; both callbacks take an `ILiveTranscriptionMessageInfo*`. `OnStatusChanged` gets a `ZoomVideoSDKLiveTranscriptionStatus` from `onLiveTranscriptionStatus`. A typical forwarding override looks like this:

```cpp
void onOriginalLanguageMsgReceived(ILiveTranscriptionMessageInfo* info) override {
    m_transcription->OnOriginalLanguageReceived(info);
}
```

All four overrides live in `MyDelegate`, the example's `IZoomVideoSDKDelegate` subclass in the anthropics/knowledge-work-plugins repository.